**`cmek` and `storage`**

`cmek` is the Enterprise Frontier Safeguards (EFS) feature that lets a customer's traffic use an encryption key held by either the platform or the customer. `storage` does the same for a bucket, which again may be held by the platform or by the customer. Both are keys in `programs.efs.features` on the customer's Claude Platform user profile, where each has its own `status` of `active` or `inactive`:

```json
{
  "cmek": { "status": "active" },
  "storage": { "status": "active" }
}
```